Priyanka maintains an internal dashboard for a logistics company. Her team stored the ID of one skill in a config file months ago, and she now wants the dashboard to show that skill's current details. Her workaround so far has been a hand-kept spreadsheet that drifts out of date.

The Claude API has an endpoint for this lookup, called Get Skill. It takes the ID of one skill and returns the matching Skill object. The request is a `GET` to `/v1/skills/{skill_id}`, with the stored ID placed in the path:

```bash
curl https://api.anthropic.com/v1/skills/$SKILL_ID \
    -H 'anthropic-version: 2026-10-21' \
    -H "Authorization: Bearer $ANTHROPIC_API_KEY"
```

Since she already knows which skill she wants, this single-record call fits, and the dashboard can read the returned object instead of the spreadsheet.